**Uses of Configuration-Driven Hooks**

Configuration-Driven Hooks are Claude Code hook scripts that take their behavior from a JSON configuration file, such as `.claude/my-plugin.local.json` in the published example. The hook-development reference of Anthropic's plugin-dev toolkit recommends the pattern for four purposes:

- User-configurable hook behavior
- Per-project settings
- Team-specific rules
- Dynamic validation criteria

In the example, the file's values determine whether strict mode is on and what maximum file size the hook enforces.